**`rate_limits.spend_limit` and the Spend limit bar in Claude Code**

`rate_limits.spend_limit` is a status line field that Claude Code added in version 2.1.251 on August 28, 2026. It shipped together with a Spend limit bar in the `/usage` command. Both additions were aimed at one group of users: developers who work behind a Claude apps gateway that has spend limits. The bar put the limit in `/usage`, and the field made it available to the status line.